# Two enums behind screen share capture in the Zoom Meeting SDK

The Windows Meeting SDK guide in the partner-built Zoom plugin (anthropics/knowledge-work-plugins) relies on two enumerations. One names the kind of raw data an app asks for, and the other describes what is happening to a share.

`RawDataType` selects the stream and has two members:

```cpp
enum RawDataType {
    RAW_DATA_TYPE_VIDEO = 0,  // Video frames
    RAW_DATA_TYPE_SHARE       // Screen share frames
};
```

Video frames come from a webcam, while share frames come from a screen, a window or an app. The choice of value does not change the interfaces involved. In both cases the app subscribes through an `IZoomSDKRenderer` and receives frames in its own implementation of `IZoomSDKRendererDelegate`.

`SharingStatus` is the value passed to a share listener's `onSharingStatus` method. The guide lists ten members:

```cpp
enum SharingStatus {
    Sharing_Self_Send_Begin,     // You started sharing
    Sharing_Self_Send_End,       // You stopped sharing
    Sharing_Other_Share_Begin,   // Someone else started sharing
    Sharing_Other_Share_End,     // Someone else stopped sharing
    Sharing_View_Other_Sharing,  // Viewing someone's share
    Sharing_Pause,               // Sharing paused
    Sharing_Resume,              // Sharing resumed
    Sharing_ContentTypeChange,   // Content type changed
    Sharing_SelfStartAudioShare, // Started audio share
    Sharing_SelfStopAudioShare   // Stopped audio share
};
```

The first five concern who is sharing. The `Self_Send` pair marks the start and end of your own share, the `Other_Share` pair marks the start and end of another participant's, and `Sharing_View_Other_Sharing` means you are viewing someone's share. The remaining five report a pause, a resumption, a change of content type, and the start or stop of an audio share.